**Grouping connector activity in Claude organization analytics**

Three dimensions are available for breaking down connector activity in the beta organization Analytics API of the Claude API: `"user_id"`, `"rbac_group_id"` and `"product"`. They match the ones offered for artifact activity through `BetaAnalyticsArtifactGroupBy`. On the connector side, the type that lists these grouping dimensions is `BetaAnalyticsConnectorGroupBy`.

```
BetaAnalyticsArtifactGroupBy = "product" or "rbac_group_id" or "user_id"
BetaAnalyticsConnectorGroupBy = "product" or "rbac_group_id" or "user_id"
```